**Making Claude on-by-default in Slack channels without hardcoding an `slws_` ID**

*Question: Want Claude on by default workspace-wide via Terraform. Don't know the Claude Tag ID. Options?*

Let a data source resolve it. In Anthropic's Terraform provider, the `anthropic_beta_claude_tag_slack_workspace` data source finds the workspace's `slws_` ID from Slack's own ID, and the resource uses the result:

```hcl
data "anthropic_beta_claude_tag_slack_workspace" "main" {
  find_one_by = {
    slack_workspace_id = "T01ABCD2EFG"
  }
}

resource "anthropic_beta_claude_tag_slack_workspace" "main" {
  id = data.anthropic_beta_claude_tag_slack_workspace.main.id

  settings = {
    enabled = true
  }
}
```

Here `enabled = true` turns Claude on in every channel that doesn't set its own value. The workspace must already be set up, and the first apply permanently clears stored settings left out of `settings`. Check the Claude Tag spend limit beforehand if the workspace is newly connected. The Claude Tag API is in beta, for Claude Enterprise organizations only.